**Got `version_below_minimum` on a machine running a newer build than we require. Bug? Also seeing `policy_invalid`.**

It isn't a bug. In Claude Code's `claude_code.managed_settings_resolved` event, the `error.type` value `"version_below_minimum"` covers both limits: a version under `requiredMinimumVersion` and a version over `requiredMaximumVersion`. Check whether your policy sets a maximum.

`"policy_invalid"` has two possible causes. Either the managed settings hold an error serious enough to stop Claude Code from starting, or an admin source failed to load for some reason other than a denied read, which leaves Claude Code unable to check organization login or provider enforcement.

Both values appear only on events whose `managed_settings.trigger` is `"refused"`, and the event needs Claude Code v2.1.274 or later.